A checksum mismatch after a Claude Enterprise download can come from hashing the wrong thing. One mistake is digesting the file as the user uploaded it, since claude.ai may have stored a processed image or extracted text. Another is digesting an artifact's whole JSON response when only the text inside `content`, encoded as UTF-8, counts. In the Compliance API, a file's `size_bytes` and `md5` describe the stored content, and the values from Get artifact metadata describe that encoded artifact text.